**Second round of trimming in my Claude agent. For the task budget, do I subtract only what I dropped this time?**

Subtract everything you have dropped so far, across all rounds. In the Claude API's task budgets beta (header `task-budgets-2026-03-13`), `task_budget.remaining` is `total` minus a running sum: the token usage of every message your client has taken out of the history. Suppose `total` is 128,000, the first trim removed messages worth 30,000 tokens and the second removed 25,000. The sum is 55,000, so you send `remaining` as 73,000. Exclude whatever is still in the request, such as the recent messages you kept and any summary your code inserted. The server counts those tokens on its own.